`footerLinksRegexes` gives Claude Code clickable footer badges built from regex matches in turn output, and it is set in user or managed settings. The badges render alongside a custom status line when one is configured, so you can have both. The two serve different purposes. Footer badges turn IDs from the conversation into links without a script, whereas a status line is a script-driven row that computes its own content from session data.